A beekeeping advice app keeps telling hobbyists to split hives too early in spring. Its developer suspects that one line of the prompt misleads Claude, but the finished answers give no clue about which line.

The Claude Messages API can show the path to the answer. Claude's reasoning comes back in thinking blocks, ahead of the reply, and their text is hidden by default. Adding `display` with the value `"summarized"` to the `thinking` field fills each block with a readable summary:

```python
thinking={"type": "adaptive", "display": "summarized"}
```

With this Python argument in place, the developer can read how Claude interpreted the prompt and fix the wording. The same summary could also be shown to beekeepers who want the reasoning behind a recommendation. It is a summary and never the raw thinking. A request costs the same whether or not the summary is turned on.